Mixed traffic, in Claude API latency work, means one codebase making more than one kind of call, such as an interactive path alongside a nightly job. Each kind gets its own latency profile, its own ranking of candidate changes and its own report. Folding them into a single figure misleads whoever reads the results. An application that has only one kind of traffic needs no such split, and the point does not need to be raised for it.